**Manual permission mode in Claude Code**

Manual mode is the Claude Code permission mode in which you approve most edits and commands yourself, so you see each one before it happens. It is safe, but it has two costs: after the tenth prompt you begin approving without reading, and work stands still while you are away from the keyboard. Inside a session, `Shift+Tab` cycles through the permission modes, and Manual is one of them. To begin a session in Manual mode, launch it from your shell with this flag:

```bash
claude --permission-mode manual
```